# Reference card: where each value lives in preview code

Event deltas in Claude Managed Agents preview an agent's text during generation. The feature is in beta on the Claude API, Amazon Bedrock, Claude Platform on AWS, and Claude Models on Google Cloud (Anthropic managed). The attribute paths below are for the Python SDK.

| You need | On | Read |
| --- | --- | --- |
| ID of the event about to be previewed | `event_start` | `event.event.id` |
| Type of that event | `event_start` | `event.event.type` |
| ID that a fragment extends | `event_delta` | `event.event_id` |
| The fragment's text | `event_delta` | `event.delta.content.text` |
| ID of the final message | `agent.message` | `event.id` |
| Final text | `agent.message` | `block.text` for each block in `event.content` with `block.type == "text"` |
| A thread's role | Session thread | `thread.parent_thread_id` |

**The three IDs.** For one message they hold the same value, so a `previews` dictionary can be seeded at the start and looked up later:

```python
snapshot = accumulate_managed_agents_event(None, event)
if snapshot is not None:
    previews[event.event.id] = snapshot
```

This runs on `event_start`, where no earlier snapshot exists and the helper's first argument is `None`.

**The two texts.** A fragment can go straight to the terminal with `print(event.delta.content.text, end="")`. It remains a display aid. The buffered `agent.message`, emitted when the model request completes, is authoritative.

**The thread role.** In a multiagent session, a null `parent_thread_id` identifies the primary thread. Every thread with a non-null value is a child.

**The paths.** These values arrive over one of two endpoints, and only the first contains `events` in its path:

- `GET /v1/sessions/{session_id}/events/stream`
- `GET /v1/sessions/{session_id}/threads/{thread_id}/stream`

A hybrid ending in `/threads/{thread_id}/events/stream` does not exist, even though the Python method for thread streams is named `client.beta.sessions.threads.events.stream`.